Each approval gate for an enterprise Agent Skill, a directory of instructions for Claude, measures one thing:

* **Triggering accuracy:** activation for the right queries and inactivity for unrelated ones
* **Isolation behavior:** correct operation on its own
* **Coexistence:** whether adding the Skill degrades other Skills
* **Instruction following:** whether Claude follows the Skill's instructions accurately
* **Output quality:** correct, useful results

Gates for all five should be established before any Skill is deployed.